**Org default and Organization labels**

**Org default** and **Organization** are the labels that **Settings > Design systems** in Claude Desktop on third-party (3P) puts on design systems supplied by an admin. A design system is a set of brand files, including colors, type, logos and rules. Users can't update or remove the ones with these labels, but they can choose their own default. On a request for a design or a deck, Claude uses the default design system or the one that the user asks for.